A mismatched React version is a common problem in Zoom UI Toolkit projects. For that reason, developers are advised to check the peer dependencies of the package they installed before moving on to deep debugging. The advice appears under "Confirm Framework Constraints" in the UI Toolkit 5-Minute Preflight Runbook, a checklist in the partner-built Zoom plugin of the anthropics/knowledge-work-plugins GitHub repository.